**Q: Once a custom connection is working, why shouldn't Claude simply tell the owner it's all set?**

The build-connector skill in Anthropic's Small Business plugin counts that as overselling reliability. A custom connector is not a first-party integration, and an owner who thinks it is will not investigate when data quietly goes stale. A bare "All set — ServiceTrade is connected." is the skill's example of what to avoid. Instead, Claude is told to explain how the connection can break. The first two points in the skill's example cover token expiry and vendor changes:

```
  - The token expires in 90 days. I'll flag it before then.
  - If they change their API, this stops working. No warning from their side.
```